**How permissions work in Claude Code project threads**

A project in Claude Code (public beta on Pro, Max, Ultra, Team, and Enterprise plans) is one ongoing conversation in which Claude starts a thread for each task. A thread runs as a cloud session unless Claude runs it on your computer through Remote Control, and the two locations handle permissions differently.

Both kinds of thread use auto mode when it's available. In auto mode most tool calls proceed without asking you. For a cloud thread, auto mode and the approvals you give are what you rely on, because cloud threads don't read permission rules from a repository's `.claude/settings.json`. A rule committed to that file has no effect on a cloud thread.

A thread on your own computer also runs in auto mode, so Claude runs commands and edits files in the connected folder without checking each time. When auto mode is unavailable or turned off in that computer's Claude Code, the thread runs without it, and any permission prompt it raises waits for your answer in the thread.

To choose a different mode for local threads, start `claude remote-control` with `--settings` and a file that sets `disableAutoMode` to `"disable"`. After that, `permissions.defaultMode` can select another mode, such as `default`, `plan`, or `dontAsk`. That second setting may live in the same file or in the computer's own settings.

Wherever a thread runs, approval happens in one place. The prompt appears inside the thread that raised it, and the thread waits until you answer it there. Writing "go ahead" to Claude in the project conversation leaves the thread waiting, so open the thread itself and respond to the prompt.